A VP of engineering must decide whether her analysts should spend weeks writing instructions for an AI agent, and she wants evidence that it changes accuracy.

Anthropic's data team published figures on June 3, 2026 in "How Anthropic enables self-service data analytics with Claude." Without skills, Claude's ability to answer analytics questions accurately didn't exceed 21% on the team's evals. Adding skills raised the numbers consistently above 95% in aggregate and regularly to around 99% in certain domains.

A skill, in Claude Code, is a folder of markdown the agent reads on demand. For analytics, the team uses skills to tell the agent which sources to consult in what order, how to navigate ambiguous data and what a finished analysis looks like. The figures come from Anthropic's own evals.